**When one response asks for more than one tool**

Suppose an application on the Claude Messages API, using a model that supports async tools, declares a slow `run_tests` tool that it runs in the background and a quick `list_packages` tool that it answers right away. Claude isn't limited to one call per response, so the application's loop may receive multiple tool calls together, with background (async) calls among them. The name for this behavior is parallel tool use, and a developer building an async tool loop should plan for handling it.